`customer-bucket-setup.tf` is the Terraform file for Amazon S3 storage with Enterprise Frontier Safeguards (EFS) on Claude Platform. It creates a single bucket that holds retained data, transcripts and review files, a KMS key that encrypts the bucket, and seven IAM roles that Anthropic uses. Anthropic's documentation shows a copy meant only for reading. That copy has the placeholder `o-xxxxxxxxxx` where Anthropic's AWS organization ID belongs, so it must not be deployed. The deployable file comes from the Claude Console.